**Q: My custom tool sends an invoice email. Will the Claude Managed Agents reference loop in Python guarantee it goes out only once?**

It won't. The reference custom tool loop, the `async` pattern for the beta sessions API, can restart because it keeps each call's state from the session's events. If the process dies while a tool is running, though, that tool runs again after the restart. Your email could be sent, the process could die before the `user.custom_tool_result` event is delivered, and the restarted loop would execute the tool a second time.

Custom tools therefore have to be safe to repeat. That work belongs in your `call_tool(name, input)` function. For the invoice tool, check your own records for whether that invoice was already emailed, and skip the send if it was.